**Q: We set up Claude's Litigation Legal plugin as defense-side, and now we're taking plaintiff cases as well. I figure I can change that one setting without redoing the entire onboarding interview?**

You can. The `customize` tool in the Litigation Legal plugin provides guided customization of your litigation practice profile, and its stated purpose is to "change one thing without re-running the whole cold-start interview." The cold-start interview is the plugin's initial setup, handled by `cold-start-interview`. Side is one of the settings that `customize` adjusts, with plaintiff, defense and mixed as the values, so mixed would describe a practice taking both kinds of case. Practice role is another setting that the Claude marketplace listing names as adjustable through the same tool.